A project owner who prefers not to be asked before every Claude API test run has an alternative. The runs that measure cost changes, namely the baseline and each lever's validation pass, spend real money and so need explicit sign-off. One option is to review the expected cost and agree run by run. The other is to agree a single time to a sum that spans the whole set of runs, an arrangement known as a measurement budget.